With the Azure work signed off, a developer of a board-game rules assistant holds a vault address, a key name and a tenant ID. He wants Claude to know about the key, and he wants proof the connection works before going further.

Registering an Azure Key Vault key as a customer-managed encryption key (CMEK) happens in the Claude Console, under **Encryption keys** on the Data retention page:

1. Click **Add key**, type a **Display name**, choose **Azure Key Vault**, and click **Continue**.
2. Confirm the key carries the **Organization tag** shown, fill in **Vault URI**, **Key name** and **Tenant ID**, keep **Client ID** empty, and click **Add**.
3. Find the key in the list and click **Verify**.

A passing check displays **Connected**, and a failing one displays **Connection failed**. Attaching the key to a workspace is a separate step that comes later.